**Limiting an agent's web reading to chosen sites**

Developers with an API account who want to pick the sites an agent may read, or shut certain sites out, can do so by configuring domains on the agent's web search and web fetch tools. Either a set of allowed domains or a set of blocked domains can be given. Anthropic announced this option on August 19, 2026, in the Claude changelog, and the product it applies to is Claude Managed Agents.